**Q: I've shipped plenty of iOS apps and I'm now refactoring our Zoom Contact Center integration. My understanding is that the code handling rejoin URLs should stay tied to the video side. Correct?**

Correct, going by the Zoom plugin's `contact-center/ios` skill in Anthropic's `anthropics/knowledge-work-plugins` repository. One of its hard guardrails for the Zoom Contact Center SDK for iOS reads: "Keep rejoin URL handling connected to the video service path." A refactor should therefore leave that connection in place. Of the four services that the skill lists for the SDK, the video one is `videoService`. The rejoin flow is among the topics named in the skill's description, and "handleRejoinVideoOpenURL" is one of the skill's listed triggers.